**As a supervising attorney, how can I tell where each citation in a student's AI-scaffolded memo came from?**

The memo skill in Anthropic's claude-for-legal legal-clinic plugin tells Claude to tag every suggested citation with its origin. Citations retrieved from a legal research connector carry `[Westlaw]`, `[CourtListener]` or the name of the MCP tool that returned them. Those found through web search are tagged `[web search — verify]`. A citation recalled from training data gets `[model knowledge — verify]`. When the supervising attorney or the case file supplied the citation, the tag is `[user provided]`.